**Decision guide: can this Docker Compose MCP tunnel change without a gap?**

A Claude Enterprise MCP tunnel on a single Docker Compose host can keep serving through a change if a second Compose project is started from the same directory before the first is stopped. Not every install qualifies. Answer the four questions below before choosing that route.

**Is the tunnel under its tunnel client limit?** It must be below the limit. The method connects a new tunnel client while the existing one is still running.

**Which services does `docker-compose.yaml` define?** Only `setup`, `mcp-proxy` and `tunnel-client` are allowed. Any additional service rules the method out.

**Does the file contain `name`, `networks`, `ports`, `container_name` or a named volume?** One of these is enough to disqualify the install.

**Do the MCP servers use the first project's Docker network?** They must not. The second Compose project receives a network of its own, so servers that rely on the first project's network make the method unavailable.

All four conditions have to be met together. When even one fails, use the standard Docker Compose deploy and accept the gap:

```bash
docker compose stop tunnel-client &&
  docker compose up -d --force-recreate mcp-proxy tunnel-client &&
  sleep 5 && docker compose logs mcp-proxy
```

With this deploy, new requests are not taken until open calls have ended and the recreated tunnel client has connected. A stopping tunnel client allows open calls up to 60 seconds to end.